`display_name` and the secret values on a Claude Managed Agents vault credential can be updated after creation, and so can `injection_location` on environment variable credentials, where it controls whether the secret is substituted into request headers, the request body or both. Four structural fields cannot be edited: `mcp_server_url`, `secret_name`, `token_endpoint` and `client_id`. Giving any of these a different value means archiving the existing credential and creating a new one. A vault is the per-user credential collection in Managed Agents, which is in beta.